Before connecting an assistant to the ERP and the shared drives, an IT administrator at an extrusion plant asks whether an eager user could talk it into changing records simply by approving the change.

The write guard in Claude for Manufacturing says no. As stated in the plugin's `approval-gates.md` file, no skill writes to NetSuite, Infor M3, SharePoint, Outlook, Teams, Slack or Fusion, "approval or not." A user's yes therefore does not unlock a write. The exception is a write path that a `custom-connector` engagement explicitly granted.

For Infor M3 the guard has a specific meaning: no call outside the read table in `erp-connectors.md`. If the plant runs M3, that table is the list for the administrator to review. Fusion has one narrow exception for creating new documents, which the file says is not a write to a record.